**Python and TypeScript versions of the Browser Toolset Quickstart compared**

The Browser Toolset Quickstart in anthropics/claude-quickstarts ships in two languages that differ in a few names and behaviors.

| | Python | TypeScript |
| --- | --- | --- |
| Runtime | Python 3.10+ | Node.js 20+ |
| SDK | `anthropic` 2.0 or later | `@anthropic-ai/sdk` 1.0 or later |
| Browser toolset helpers | `anthropic.tools.browser` | `@anthropic-ai/sdk/helpers/beta/toolsets` |
| Run a task | `python run.py "<task>"` | `npm run start -- "<task>"` |
| `--help` | answered by `run.py` | goes to the model, since `run.ts` reads no options |
| Example URL policy | `example_policy` | `examplePolicy` |
| Model-free check | `python exercise.py` | `npm run exercise` |

The shared behavior is larger. Running a task requires a key in `ANTHROPIC_API_KEY`, takes the whole command line as the task, and prints the model's tool calls followed by its final answer as they arrive. The example policy, which illustrates placement and is not meant for production, allows just the empty tab plus http(s) pages on hosts (and their subdomains) in the comma-separated `ALLOWED_DOMAINS`. Its default is `example.com,iana.org`, and an empty setting admits no host.

The `exercise` script works without a key. Against a localhost page, the only one its policy admits, it gets answers to `navigate`, `read_page`, a `left_click` on a `ref_N` and `get_page_text`. It gets `is_error` refusals for a `navigate` by `127.0.0.1` and a `wait` over 30 seconds, and exits non-zero on any other outcome.

The example driver omits screenshots, scrolling, typing, form input, find, tabs, uploads and downloads, console and network reads, JavaScript execution, click modifier keys and multiple tabs. It also omits cleanup after Ctrl-C, which in TypeScript leaves the temporary profile directory behind.